**Why did Anthropic launch Claude's memory for work teams first instead of releasing it to everybody?**

At the launch on September 11, 2025, Anthropic said that memory, the feature that lets Claude remember projects and preferences across conversations, "introduces new safety considerations." The company said it had designed memory to be useful in work settings while avoiding sensitive conversations and topics. It also chose a phased approach that started with teams at work, which it framed as a way to deploy the capability responsibly. Anthropic said then that it would continue to evaluate and test how memory works across the different ways people use Claude before expanding availability.